`sandbox_apply: Operation not permitted` appears when macOS refuses to start Claude Code's sandbox. Since Claude Code 2.1.333, the error names the likely cause, which is another sandbox. The same version improved the Amazon Bedrock "model identifier is invalid" error. When Claude Code can't confirm a region prefix such as `eu.`, that message now says so and explains how to fix it.